Buyers in a sell-side M&A process want to know how they will be judged, so the evaluation criteria are always to be included when Claude drafts a process letter. Clarity, professionalism and organization are also called for, on the grounds that such a letter sets the tone for the whole deal. Both points are among the notes in process-letter, a skill in the Investment Banking plugin of Anthropic's GitHub repository anthropics/financial-services.